**Q: Inputs for `anthropic_organization_users`? Anything required?**

Nothing is required. The `anthropic_organization_users` data source in the Anthropic Terraform provider (public beta) takes three arguments, and all three are optional:

- `email` (String) filters by user email.
- `max_items` (Number) sets the maximum number of items to fetch.
- `roles` (List of String) filters to users whose `role` equals one of the supplied values.

A lookup by email address looks like this:

```hcl
data "anthropic_organization_users" "one" {
  email = "user@example.com"
}
```

The organization users that the data source returns appear in `items`, which is a read-only list and is not something you set.